# Troubleshooting: an EFS applicant's features are not active

**Symptom.** A customer applied directly to Anthropic for Enterprise Frontier Safeguards (EFS). Your platform retrieves their user profile on a schedule, and the `storage`, `cmek` and `human_review_exemption` features still don't read `active`.

This Python call retrieves the profile and prints its programs:

```python
client = anthropic.Anthropic()

profile = client.user_profiles.retrieve(profile_id)

print(profile.programs)
```

**What turns the features active.** Two events must both happen: Anthropic approves the customer, and the customer accepts the EFS terms in the Verification Portal. After that, all three features become `active`.

**What to check.**

- Confirm that the customer received the "Apply from a vendor's link" instructions from you.
- Confirm that the user profile for their internal use was linked. Either they told you they had already linked it, or you created an enrollment link for it once they were ready.
- Ask the customer where their application stands. The API response might not show a decline, so polling alone can leave you waiting on an application that was turned down.

**What to do meanwhile.** Serve them as a customer without EFS until the final onboarding step.

**Once all three are `active`.** Set up the customer's bucket and key, then start sending their requests with the user profile ID. The scheduled check continues after launch, because EFS may be used for this customer only while the three features stay `active`. Moving the traffic is how you end EFS for them.